**Design note: shaping documents into `search_result` blocks for Claude**

This note covers how a knowledge-base application should convert stored articles into `search_result` blocks, the Claude Messages API content type that lets Claude attribute answers to your documents.

*Sources.* Each citation carries the `source` that the application supplied, so the value should be a clear, permanent URL. One source format should be used throughout the application.

*Titles.* The `title` also travels with each citation. It should be descriptive and should accurately reflect what the result contains. Formatting should stay consistent from one result to the next.

*Block boundaries.* A long article should be divided into logical text blocks in the `content` array. Smaller, focused blocks give Claude finer citation boundaries, while a single large block means each citation returns the whole text.

```json
{
  "type": "search_result",
  "source": "https://docs.company.com/api-guide",
  "title": "API Documentation",
  "content": [
    { "type": "text", "text": "Authentication: All API requests require an API key." },
    { "type": "text", "text": "Rate Limits: The API allows 1000 requests per hour per key." }
  ],
  "citations": { "enabled": true }
}
```

*Media.* Search results support text content only. The converter must leave an article's images and other media out of the `content` array.

*Supporting remarks.* A search tool may want to add a note, such as the product edition that an article covers. A `tool_result` holding search results cannot also hold a standalone text block, so the note becomes one more text block inside a result's `content` array. There it is citable like the rest of the article.